The `tunnel-client` service briefly runs as two containers when a Docker Compose host of a Claude Enterprise MCP tunnel switches connect tokens. The second tunnel client reads the newly stored token. The tunnel must be below its tunnel client limit for this to work. From the deployment directory, in the same shell as all other steps of the switch, run:

```bash
OLD=$(docker compose ps -aq tunnel-client)
docker compose up -d --no-deps --no-recreate --scale tunnel-client=2 tunnel-client
NEW=$(docker compose ps -aq tunnel-client | grep -v "$OLD")
```

`OLD` is set before scaling and `NEW` after it.